*Help, a Claude Managed Agents `session.usage` event shows a `budget` with an amount of "500". Did someone on my team authorize five hundred dollars for this session?*

Nobody did: that cap is $5. A Managed Agents budget amount is expressed in cents, so "500" means five dollars. The `budget` in the event is an echo of the budget currently set on the session, placed next to `list_cost` so that consumed cost and the cap arrive in the same event. The echo is present when the session has a budget. A budget is the spending cap at which the session pauses with `stop_reason: budget_reached` instead of overspending, so divide the amount by 100 before you display it as dollars.